**Design note: round trips in a bash-and-editor harness on Claude Fable 5.1**

*Context.* Our coding agent gives Claude Fable 5.1 a shell tool and an editor tool through the Claude API. A typical request reads "fix the failing date test." Nothing in that sentence lists files, yet the job implies reading the test, the module under test and the project config, and none of those reads depends on another.

*Expected behavior.* When a request names several things to fetch, Claude Fable 5.1 usually sends the tool calls in parallel. Our harness falls under the exception. In custom coding agents, bash-and-editor harnesses and computer use, where the next independent calls follow from the task without being asked for explicitly, Claude Fable 5.1 might make one call per turn.

*Impact.* The quality of the answer stays the same either way, so this is an efficiency concern. Every additional turn spends tokens, adds a round trip and lengthens wall-clock time.

*Decision.* The harness ends the current request with one sentence:

```text
First privately list what you need next; then request every item that doesn't depend on another's result in this one response.
```

*Placement.* The sentence goes out whenever the harness returns tool results. It directly follows the user message holding those results, as a turn-scoped system message. That term means an entry in `messages` with `role: "system"` and `clear_at: "next_user_message"`, which the API clears once a later user message exists. The feature is in beta, so requests carry the `mid-conversation-system-clear-at-2026-08-21` beta header. Copies sent on earlier turns remain in the history unmodified.